Subtext, the session replay product for AI agents, gets its session capture from Fullstory, and its Claude marketplace listing calls that capture "best-in-class." Four things are included: Fullcapture behavior, pixel-perfect screenshots on demand, DOM diffs, and windowed console and network context. Documentation for Subtext is at subtext.fullstory.com/docs/introduction.